**Computer access and Trusted Devices**

Computer access and Trusted Devices are security settings for the unified Claude experience, which merges Chat and Cowork for Claude Enterprise. They control whether web, mobile, and scheduled tasks can use a member's linked computer, meaning a computer connected through the Claude desktop app so that Claude can work with local folders, local MCP servers, and applications. They also require members to verify each new device.